`virtualAudioSpeaker` and `virtualAudioMic` are fields of the session context in the Zoom Video SDK for Linux. The Zoom plugin's PulseAudio guide, in the anthropics/knowledge-work-plugins repository, calls setting them the "Better Approach" for Docker or headless environments, compared with creating PulseAudio virtual devices through `pactl`. Its C++ example assigns both:

```cpp
session_context.virtualAudioSpeaker = new VirtualSpeaker();
session_context.virtualAudioMic = new VirtualMic();
```